**Order of strategies in `context_management.edits`**

The `edits` list inside `context_management` holds the context editing strategies for a Claude API request. When it contains both `clear_thinking_20251015` (clears old thinking blocks) and `clear_tool_uses_20250919` (clears old tool results), the `clear_thinking_20251015` entry must come first. The Claude Cookbook memory tutorial for Claude Sonnet 4.6 (May 22, 2025) described context management as beta and used this Python configuration:

```python
context_management={
    "edits": [
        {"type": "clear_thinking_20251015",
         "keep": {"type": "thinking_turns", "value": 1}},
        {"type": "clear_tool_uses_20250919",
         "trigger": {"type": "input_tokens", "value": 35000},
         "keep": {"type": "tool_uses", "value": 5}},
    ]
}
```